A final search through a surf-forecast summarizer still turns up nine matches for patterns tied to the old client library. The developer, who has just upgraded to the `anthropic` Python SDK 1.x, is unsure whether to change them all or ignore them all.

Each match gets examined, and any that stays needs a stated reason. Valid reasons include:

- `httpx` use unrelated to the SDK, such as the app's own call to a wave-data service. The SDK's HTTP layer moved to `httpx2`, which concerns objects passed to or received from the SDK.
- `Raw*` names.
- `output_format=Model` passed to a helper method, which is still correct:

```python
client.beta.messages.parse(..., output_format=Order)
```

A match with no such reason is a missed edit and gets fixed. The reasons for the rest go into the upgrade report.